**Could someone show me Python for the dollar cost of one Claude Opus 5.5 call, caching included?**

With the Anthropic Python SDK, read `response.usage` and apply Claude Opus 5.5's list prices per million tokens: $4.00 input, $0.20 cache read, $20.00 output.

```python
client = anthropic.Anthropic()
response = client.messages.create(
    model="claude-opus-5-5",
    max_tokens=1024,
    messages=[{"role": "user", "content": "Hello, Claude"}],
)
usage = response.usage
cache_writes = usage.cache_creation
writes_1h = cache_writes.ephemeral_1h_input_tokens if cache_writes else 0
writes_5m = cache_writes.ephemeral_5m_input_tokens if cache_writes else 0
cost = (
    usage.input_tokens * 4.00
    + writes_1h * 4.00 * 2.0
    + writes_5m * 4.00 * 1.25
    + (usage.cache_read_input_tokens or 0) * 0.20
    + usage.output_tokens * 20.00
) / 1_000_000
print(f"Request cost: ${cost:.6f}")
```

One-hour cache writes bill at 2x the input price and 5-minute writes at 1.25x; both count as 0 when `usage.cache_creation` is absent. For another model, replace all three prices. The 0.05x cache-read multiplier here is Claude Opus 5.5's and differs by model.